`allowed_tools` on `ClaudeAgentOptions` (Claude Agent SDK, Python) accepts built-in tools and custom MCP tools in one list. The SDK ships `Read`, `Edit`, `Bash`, `Grep` and more, and each is added by its plain name. Custom tools use the pattern `mcp__{server_name}__{tool_name}`. The example combines two built-in tools with `check_policy` from a server named `expense`:

```python
allowed_tools=["Read", "Grep", "mcp__expense__check_policy"]
```

The list is an allow-rule that makes tools available. Tools that write files or run shell commands prompt for approval unless `permission_mode` is `"acceptEdits"` or `"bypassPermissions"`.